An operations analyst at a hotel chain is designing a table of access to the company's Claude projects. She wants columns that are filled in for every row, whether the row describes a person, a team or the entire company.

The Claude Compliance API's List project collaborators endpoint, `GET /v1/compliance/apps/projects/{project_id}/collaborators`, gives her three such columns. All four kinds of entry (user, group, organization and organization role) share these fields:

- `type`, which says which kind of collaborator the entry is
- `granted_at`, a timestamp in RFC 3339 format recording when access was granted, such as `2019-12-27T18:11:19.117Z`
- `role`, the role granted on the project

The `role` field takes one of four values: `"admin"`, `"editor"`, `"owner"` or `"viewer"`. She can parse `granted_at` as a date-time and treat `role` as a four-option category. The identifying field differs by `type` and needs separate handling.